**Choosing a cross-region inference profile for Claude Code on Bedrock**

On Amazon Bedrock, Claude Code can derive a cross-region inference profile from the `AWS_REGION` variable. A user who wants a particular profile to be preferred over that derived one has had a way to say so since Claude Code 2.1.224. That version introduced an environment variable for the purpose, named `ANTHROPIC_BEDROCK_REGION_PREFIX`.